The same add-on can accomplish less in a Claude chat than it does in Cowork, and that's expected. Support differs by app, so chat, Cowork and Claude Code each take only the parts they can handle and leave the rest unloaded. A local connector, for instance, works in Claude Code but not in chat. The parts in question (skills, commands, MCP connectors and agents) are what a plugin packages together.